To find the IAM permission for a user profile request on Claude Platform on AWS, start from the method and path. A `POST` to `/v1/user_profiles` needs `CreateUserProfile`, and a `GET` on that path needs `ListUserProfiles`. For a single profile at `/v1/user_profiles/{id}`, `GET` maps to `GetUserProfile`, `POST` to `UpdateUserProfile`, and `DELETE` to `DeleteUserProfile`. Posting to `/v1/user_profiles/{id}/enrollment_url` requires `CreateUserProfileEnrollmentUrl`. All six actions carry the `aws-external-anthropic` service prefix, as in `aws-external-anthropic:GetUserProfile`.